Kept Helm values need updating before they install the replacement for a compromised Claude Enterprise MCP tunnel. After the Owner creates the new tunnel, change `tunnel.id` and `tunnel.domain`, and set `tunnel.connectTokenSecret` to the new token's Secret.

Argo CD users edit the Application and keep its name, which is safe because its stack is stopped. Record the `setup.skip` value and set `setup.skip: false`. After the first successful sync, restore the recorded value and automated sync.